No Linear ticket is updated and no Slack message is posted when the email-agent demo (anthropics/claude-agent-sdk-demos) forwards a bug report. Linear and `#eng-bugs` appear only as words in the closing request to engineers. Above that request, the email lists priority, affected feature, reproducibility, reporter (`email.from_address`) and report date (`email.received_at`), then gives the AI analysis and the customer's complete subject and body. The one-click TypeScript action `forward_bugs_to_engineering` builds this text in its `forwardBody` variable.

```typescript
const engineeringSlack = "#eng-bugs";

// final line of forwardBody:
`Please investigate and update the ticket in Linear. Tag in ${engineeringSlack} when you have an update.`
```